**Q: Just connected Givebutter to Claude. What do I even type?**

A: Plain questions about your fundraising work. The Givebutter listing in the Claude marketplace suggests three examples:

- "How much did we raise in our spring appeal?"
- "Who are our top recurring donors this year?"
- "Summarize new donors from last week."

These samples point in three directions: the total raised by one appeal, a ranking of recurring donors over the year, and a summary of recently acquired donors. Each is worded in everyday language, and Claude answers it from the live data in your connected Givebutter account.